Three cloud platforms, namely Claude Models on Google Cloud (Google managed), Amazon Bedrock, and Microsoft Foundry, can apply zero data retention (ZDR) to a whole account, project, or subscription. A company whose customers (end customers) apply to Anthropic for ZDR therefore asks its account team how to send the traffic of approved end customers. Claude Models on Google Cloud (Google managed) carries one more rule: ZDR stays off the project that serves end customers who aren't approved.